**Session-level rank of `requires_action`**

`requires_action` ranks above the budget cap at the session level in Claude Managed Agents (beta) multiagent sessions. The rule matters once the session budget, a single cap shared by all threads, has been reached. Threads pause individually at that point with `stop_reason: budget_reached`, but if some thread is waiting on `requires_action`, that wait outranks the cap for the session as a whole. The ordering concerns the session level; threads paused at the cap are reported through their own `session.thread_status_idle` events.